**Q: How do I start audio and mute or unmute someone with the Zoom Video SDK for Windows?**

Audio follows the same three-step pattern that the Zoom plugin's "SDK Architecture Pattern" guide (anthropics/knowledge-work-plugins) applies to every feature: get a singleton, implement the delegate, then call methods and receive events. The singleton is `IZoomVideoSDKAudioHelper`, returned by `sdk->getAudioHelper()`. Its methods include `startAudio()`, `muteAudio(user)` and `unmuteAudio(user)`. Audio events arrive in the `onUserAudioStatusChanged` callback of your `IZoomVideoSDKDelegate` subclass.

```cpp
IZoomVideoSDKAudioHelper* audioHelper = sdk->getAudioHelper();

audioHelper->startAudio();
audioHelper->muteAudio(user);
audioHelper->unmuteAudio(user);

// Events arrive in delegate
void onUserAudioStatusChanged(...) override { }
```

The guide's join example calls `startAudio()` from the `onSessionJoin` callback.